**Briefing: the organizational lessons from monday.com's agent-first rebuild**

*Background.* monday.com rebuilt its work management platform around people and AI agents working together, with Claude at the core. In an Anthropic article dated August 20, 2026, monday's team offered five lessons to companies planning a similar rebuild:

1. The mental model is harder to change than the technology.
2. Small teams move faster when everything is changing at the same time.
3. Adoption depends on trust as much as it does on capability.
4. Capability needs infrastructure to match.
5. Build on what already works.

Three of these concern people and purpose, and they are expanded below.

*Mindset.* The team observed that people naturally want to protect quality and keep improving what already works. Shifting teams from asking "how do we responsibly improve the current product?" to asking "how do we responsibly rebuild it for a different future?" took longer than the technical work did.

*Team size.* During the rebuild, direction, UX, technology, pricing, the trust model, and the company's own definition of good were all moving at once. The team's view is that layers of stakeholders would lose that much detail. Small teams with clear ownership and fast decision rights stayed close to it.

*Continuity.* monday has always described itself as the place where people team up to drive business outcomes. The rebuild extends that promise to a new kind of team member: customers still come to monday to achieve their goals, and some of their teammates there are now agents.